**Four mistakes developers make with structured outputs on the Claude API**

**1. Treating "structured outputs" as a single switch.** The name covers two features. JSON outputs, configured in `output_config.format`, set the format of Claude's response. Strict tool use, configured as `strict: true` on a tool, guarantees schema validation on tool names and inputs. A request can use either one independently or both together.

**2. Expecting the response schema to police tool arguments.** A travel agent application defines a schema for its final itinerary, then finds a malformed argument in a call to its flight search tool. The response schema never applied there: it reaches Claude's direct output only, and leaves tool calls, tool results and thinking unconstrained. When invalid tool inputs are what breaks the application, strict tool use is the feature to enable.

**3. Assuming the JSON comes first.** With both features in one request, Claude might begin by calling the tool, which yields a `tool_use` block, or might answer with the JSON, which yields a `text` block. Code that parses the first block without looking will fail in the first case. Check the type of every block.

**4. Rewording the prompt indefinitely.** If invalid JSON, missing fields, inconsistent types or other schema violations persist despite careful prompting, further edits to the wording are the wrong tool. Structured outputs make responses follow a specific schema, which is what parsing code needs when a single missing field can break the following step.